The client-report skill in Anthropic's anthropics/financial-services repository ends its workflow with Step 8, Output, which names three deliverables for a client performance report. The first is a PDF report of 8-12 pages with firm branding. The second is a Word document for customization, and the third is an Excel data appendix, which is marked optional.